On call for a parcel-locker service, an engineer needs to see what a misbehaving agent session has attached and drop a stale configuration file. Until now this has meant writing a throwaway script each time.

The `ant` CLI handles these jobs for Claude Managed Agents (beta) from the terminal:

- `ant beta:sessions:resources list` shows the resources mounted on a session, matching `GET /v1/sessions/{session_id}/resources`.
- `ant beta:sessions:resources delete` removes one by its resource ID (such as `sesrsc_01ABC...`), matching `DELETE /v1/sessions/{session_id}/resources/{resource_id}`.
- `ant beta:files list` matches `GET /v1/files` and lists files scoped to a session, including what the agent wrote to `/mnt/session/outputs/`.

The engineer lists resources first to get the ID, then deletes. Filtering files by `scope_id`, the session ID, requires the `managed-agents-2026-04-01` beta header.